**Toggled my documents connector off in the chat. Claude's logged out of that service now, yes?**

No, it is still signed in. The toggle under **+** in the message box only controls whether Claude can use the connector in a conversation (and, outside a project, in your new chats). With the toggle off, the connector stays connected: Claude remains signed in to the service on your account, and you can turn the toggle back on later.

To sign Claude out of the service entirely, disconnect the connector. Each connector you've added has its own page, which you reach by going to https://claude.ai/customize/connectors/yours and selecting it.